Dmitri runs the observability dashboards at a software company and wants a chart that separates the plugins administrators installed from the rest. Many of the company's plugins are synced from claude.ai, so he needs to know what Claude Code's telemetry says about them.

Claude Code 2.1.246 changed the OpenTelemetry plugin events for plugins synced from claude.ai in two ways. The `plugin_id_hash` field now reflects the plugin's real marketplace. The `enabled_via` field is now `admin-install` for plugins that an admin installed.

For his chart, Dmitri can filter these plugin events on `enabled_via` equal to `admin-install` to pick out admin-installed plugins. Because the change arrived in 2.1.246, he should expect the new values only from sessions running that version or later.